Developers who want less thinking from Claude Sonnet 5.5 on the Claude API have two routes, and `disabled` is not one of them, because it returns a 400 (`To turn thinking off on this model, send "thinking": {"type": "between_tools"} ...`). One route keeps thinking on and lowers the effort level. The second switches thinking off, provided that effort stays at `high` or lower, no per-message effort change occurs, and the `thinking` object holds no additional field. That second route is `thinking: {type: "between_tools"}`.